**Retrieving organization-wide activity for a date range in the Claude API**

To see summarized activity across an entire organization over a span of dates, a caller of the Claude API sends a GET request to the path `/v1/organizations/analytics/summaries`. What comes back is a set of activity summaries whose scope is the organization and whose period is the date range. The operation is documented among the beta organization analytics endpoints, where its name is Get Activity Summaries.